The Eksplane MCP server is the connector bundled with the Eksplane plugin in the Claude marketplace. It connects to eksplane.xyz and is read-only. The plugin's listing names six things the server offers for the Eksplane AWS/EKS platform: trial guidance, information on what is proven, docs, example config, config checks and plan review.